A successful call to the advisor tool (Claude Messages API, beta), where the executor model consults an advisor model, adds two blocks to the assistant's content. First comes `server_tool_use`, with an `id`, the name `"advisor"` and an empty `input`. Next is `advisor_tool_result`, whose `tool_use_id` matches that `id` and whose `content` holds the advice. With a Claude Opus 4.8 advisor:

```json
[
  {"type": "server_tool_use", "id": "srvtoolu_abc123", "name": "advisor", "input": {}},
  {
    "type": "advisor_tool_result",
    "tool_use_id": "srvtoolu_abc123",
    "content": {"type": "advisor_result", "text": "Use a channel-based coordination pattern."}
  }
]
```